To save disk space, the developer of a Claude-powered used-car listing assistant stores one conversation per eval case and overwrites it on each repeat. Now a case passes once and fails once, and the failing conversation is gone.

The eval hill-climbing loop for Claude apps (`/claude-api hillclimb`) saves a full transcript for every rep, meaning every repeated run, of every case. Each goes in its own file named `traces/<id>_rep<k>.json`, with `<id>` the case id and `<k>` the rep number, inside each variant's directory such as `baseline/` or `v1/`. Both outcomes of the flaky case survive that way.

Storing a trace and sharing it are separate matters. Test cases get trace files too, but the analyzer, which reads transcripts and proposes the next change, is handed only the train cases' traces. That keeps the loop from tuning on the cases that measure the final result.